A customized skill in Claude Cowork can be shared with teammates. Take `/tech-debt` from the Engineering plugin: after customization it knows the team's tracker, its channels, its template, and what counts as a theme versus a status update. Sharing that version lets every squad run the same retro prep, and it makes on-call handoffs read the same way across the organization.